The head of a derivatives valuation team is checking whether a data connection for Claude covers the instruments on his book: bonds and their futures, currency forwards, swaps and options. He wants specifics for each.

The LSEG Financial Analytics Plugin, a partner-built plugin in Anthropic's `anthropics/financial-services` repository, connects to the LFA MCP Server. Six of the server's domains bear on his checklist:

- **Bond Pricing** provides bond and bond future valuation.
- **FX Pricing** provides spot and forward rates.
- **Curves** provides interest rate, credit, inflation and FX forward curves.
- **Swaps** provides interest rate swap pricing.
- **Options** provides option valuation with full Greeks.
- **Volatility** provides FX and equity implied volatility surfaces.

He should note two details: the swap pricing listed is for interest rate swaps, and the implied volatility surfaces listed are FX and equity. His team also needs LSEG data entitlements for the relevant product offerings.